**Turning site visitors into subscribers**

The founder of a small invoicing software company sees steady traffic on his blog but few people leaving an email address. He wants a better way to ask visitors to join his list, and he wants to compare two versions before settling on one.

Both jobs fall within Email Marketing Skills - Automations.app, a plugin from Poptin listed in the Claude marketplace. It designs lead capture popups, which are on-page prompts that ask a visitor for contact details, and it designs signup forms. It also plans A/B tests, in which two versions are compared. According to the listing, this work is for ecommerce and SaaS (software as a service), so his subscription software business fits, as would an online store. He could have the plugin design a popup and a form for the blog, then plan an A/B test of two versions.